The eval audit in `/claude-api build-eval` is applied to any test cases a Claude application already has. The cases are read first, then the cases, the runner and the grader are all checked, and the findings are reported before a decision is made about how much to reuse. One matter is not inferred from the files: whether the inputs are still representative of real traffic. That question goes directly to the app's owner.